Surveyors at a drone mapping company attach site documents to their claude.ai chats. A developer currently asks them to email each file to a shared inbox first, where a script looks it over. Most of them skip that step.

File checks, a beta part of Inference hooks for Claude Enterprise organizations, move the review into the upload itself. They run on Anthropic's servers. With **Check files** on, the `file` event fires for a covered file before it is stored, and the company's AI security server, an HTTPS service that returns allow or deny verdicts, makes the decision.

Two limits shape the design. Coverage is partial: only some uploads on claude.ai are checked. The file frame sent to the server holds the file's metadata and sensitivity labels, and it includes the whole file only if an Owner turns on **Send file content**. A script that reads file contents needs that setting.